**I'm new to the Claude Console. Which page shows how much our Workspaces are using and what that costs?**

Two pages cover it. For Workspace usage, go to the Usage page at platform.claude.com/usage. For Workspace costs, go to the Cost page at platform.claude.com/cost. A Workspace is a space within your Claude Console organization that separates API resources by use case. If you hold the Organization Billing role, you can automatically see cost, usage and limit values for all Workspaces in the organization.